Halfway through a website audit, the link-fixing agent reports that it couldn't change a redirect, then carries on with other pages. The developer of this SEO tool watched the main feed throughout and saw neither a request nor an error.

This matches how Claude Managed Agents (beta, header `managed-agents-2026-04-01`) treats a denial under the `auto` permission policy. When the server denies a subagent's tool call, nothing is cross-posted to the primary thread, the session-level stream. The event and the error tool result appear only on the subagent's own thread stream, and the subagent keeps running.

To find the denial afterwards, list that thread's history with the Python SDK:

```python
for event in client.beta.sessions.threads.events.list(
    thread.id,
    session_id=session.id,
):
    print(f"[{event.type}] {event.processed_at}")
```

For live monitoring, open `/v1/sessions/{session_id}/threads/{thread_id}/stream`, which doesn't replay earlier events.